**Why Claude Code blocks Claude's attempt to run a deploy skill**

Claude Code blocks a call to the skill below whenever Claude tries it and the user's message doesn't contain `/deploy` standing as its own word, free of attached punctuation. A production release therefore waits for the user, who triggers it with `/deploy`. The body lists four steps (test, build, push, verify) and uses `$ARGUMENTS` for whatever arguments accompany the invocation.

```yaml
---
name: deploy
description: Deploy the application to production
disable-model-invocation: true
---

Deploy $ARGUMENTS to production:

1. Run the test suite
2. Build the application
3. Push to the deployment target
4. Verify the deployment succeeded
```

The frontmatter field responsible for the block is `disable-model-invocation: true`.